**Porting completions-style calls to the Messages API**

Older Claude API integrations in Python may still make completions calls. Those integrations stop working once the `anthropic` Python SDK reaches 1.x, and the fix is to rewrite them against the Messages API. Part of the rewrite is selecting which model the new calls use, a decision to surface to whoever owns the code. To find the affected call sites in a 0.x project, search for three identifiers: `completions.create`, `HUMAN_PROMPT` and `AI_PROMPT`.